**An unfamiliar caller turned up in the logs for our EFS encryption key. Who do I tell?**

Contact your Anthropic account team. For Enterprise Frontier Safeguards (EFS), in beta on Claude Platform, you see who reaches your Amazon S3 bucket and your customer-managed key by checking your own logs, and any caller other than the expected ones goes to the account team.

For the key, calls from outside your team should come from the identity named on the setup page for your key's service. For an S3 bucket, `AssumeRole` calls into the IAM roles that your setup created should come from the Anthropic AWS account named in your setup file. Those appear in AWS CloudTrail **Event history** in `us-east-2`.